**`source.type` and `source.content` in a custom content document**

`source.type` is set to `"content"` when a `document` block for Claude API citations is a custom content document, the kind whose chunks the developer defines. The material itself goes in `source.content`, which is a list of content blocks. The word appears twice, once as the value of `type` and once as the name of the list field.

```json
"source": {
  "type": "content",
  "content": [
    {"type": "text", "text": "First chunk"},
    {"type": "text", "text": "Second chunk"}
  ]
}
```

Each of the two text blocks here is one citable chunk.